Midway through the afternoon, a moving company's inventory assistant starts acting inconsistently. Crews who opened a job that morning can still work with it, but the office can't start it for any new job. A teammate mentions having retired "the old one" at lunch.

These are the effects of archiving an agent in Claude Managed Agents. After `POST /v1/agents/{id}/archive`, the agent (the versioned object holding model, prompt and tools) is read-only. Sessions, the stateful interactions created from it, keep running if they already exist, which is why the morning crews noticed nothing. New sessions cannot reference the archived agent.

Waiting won't help, because archiving is permanent and has no unarchive operation. To take new jobs again, the developer creates a replacement with `POST /v1/agents` and points session creation at the new agent's ID.